**Smallest possible do-it-yourself version of programmatic tool calling: what is it, and what are the risks?**

It is client-side direct execution. You provide Claude with a code execution tool, describe the functions available in that environment, and run Claude's code locally where those functions are defined. Your application needs minimal re-architecting, and you keep full control over the environment and the instructions.

The risks are serious. Untrusted code runs outside of a sandbox, and tool calls can be vectors for code injection. Use this approach only when three things are true: your application can safely run arbitrary code, you want the smallest implementation, and Anthropic's managed programmatic tool calling on Claude Platform doesn't fit your needs.